**Pinning a model version in Claude Code**

Pinning keeps Claude Code on one exact model version, which model aliases don't do, because aliases like `opus` update over time. There are two ways to pin. You can use the model's full name, such as `claude-opus-5-5`:

```bash
claude --model claude-opus-5-5
```

Or you can set the environment variable that belongs to the alias, such as `ANTHROPIC_DEFAULT_OPUS_MODEL` for `opus`.